To keep builds easy to tell apart, a solar-panel installer's build script stamps the date into the plugin's manifest, turning `site-survey` into `site-survey-0612`. The first upload created the plugin without trouble. Every update since has been rejected with `400`.

Adding a version through the Plugins API, available to Claude Enterprise organizations, follows the upload requirements for creating a plugin and adds one more rule. The `name` in the uploaded manifest must equal the `name` of the existing plugin. A name that changes with each build breaks that rule, so the script should keep it identical to the stored one, which `GET /v1/organizations/plugins/{plugin_id}` returns.

The body of `POST /v1/organizations/plugins/{plugin_id}/versions` has the same `files[]` and `release_notes` fields used at creation, so the build date can go in `release_notes`. An upload that breaks the requirements returns `400`, and a request body over 200 MB returns `413`.